**Running a multi-step workflow as one in Claude Cowork**

A monthly close moves in order: pull the actuals, build the variance table, then draft the board memo. In Claude Cowork, each of those steps can be its own skill, and the skills can be packaged so that they run as a single process. A plugin built this way has the end-to-end process shape. The other plugin shape bundles a team's most-used skills, which do not depend on each other.